**Reproducing a project tree inside a Claude Managed Agents sandbox**

A small repository keeps a Go server in `cmd/server/`, a JavaScript client in `web/`, and a Python script in `tools/`. The developer wants an agent on Claude Managed Agents (beta, `managed-agents-2026-04-01`) to see the same layout. All three languages are supported source code types (`.go`, `.js`, `.py`), a group that also includes TypeScript (`.ts`), Rust (`.rs`) and others.

After uploading each file through the Files API (Amazon Bedrock sessions get files without it), she builds the `resources` array for session creation in Python, shown here with placeholder IDs:

```python
resources = [
    {"type": "file", "file_id": "file_abc123", "mount_path": "/cmd/server/main.go"},
    {"type": "file", "file_id": "file_def456", "mount_path": "/web/app.js"},
    {"type": "file", "file_id": "file_ghi789", "mount_path": "/tools/seed.py"},
]
```

The resulting sandbox locations are:

- `/mnt/session/uploads/cmd/server/main.go`
- `/mnt/session/uploads/web/app.js`
- `/mnt/session/uploads/tools/seed.py`

She never created `cmd/server`, `web` or `tools`. The platform makes missing parent directories automatically, including the two-level one.

Suppose she had dropped `mount_path` from every entry. The field is optional, so the files would still be mounted, but each would sit at `/mnt/session/uploads/<file_id>` and the folder structure would be lost. Supplying a `mount_path` is what places a file at a chosen path under the uploads directory.

Her teammate maintains the same launcher in Go, where the array is `Resources` and the field is `MountPath`, a spelling shared with C#. Java and PHP code would write `mountPath`.